Each new franchise that joins a home-cleaning booking platform gets its own Claude workspace. A script creates the accounts, but a person still has to click through the Claude Console to type in that workspace's traffic caps, and to remove them later.

The Rate Limits API on Claude Platform removes the manual step. It reads limits at two levels, the organization and its workspaces, and returns the same information as the Rate limits page in the Claude Console. It also writes at the workspace level: provisioning automation can set a workspace's limits and clear them from code.

In the Python SDK, organization limits are at `client.organization.rate_limits` and workspace limits are at `client.organization.workspaces.rate_limits`. These endpoints belong to the Admin API, so the script needs Admin API credentials, such as a Console Admin API key. The franchise's own workspace key won't authenticate.